Just two values pass from one Learning Commons Knowledge Graph call to another when Claude prepares a math lesson. The standard's `caseIdentifierUUID` feeds the prerequisite, learning-component, misconception and curriculum-lesson lookups, and the `lessonIdentifier` from `find_curriculum_lessons` feeds `find_materials_for_lesson`. Because those four middle lookups don't depend on each other, they can go out together in parallel, after the standard is resolved using `academicSubject="Mathematics"` and before materials are fetched. The `k12-lesson-plan-creation` skill in anthropics/k12-teacher-skills specifies this order.